**Answering a command where rows can't be drawn**

A command in a Claude Code mod should still give the user a result when its transcript row, a line the mod adds in the terminal, fails to show. The approach is to try the row first and send the same information as plain text otherwise. Inside the `command.run` hook, the JavaScript below awaits `$.ui.place`, which needs v2.1.314 or later, and returns `{ text: 'Build: passing' }` only if `placed.isPlaced` is false.

```javascript
const placed = await $.ui.place({ id: 'build-status' })
return placed.isPlaced ? {} : { text: 'Build: passing' }
```